Kwame manages a small catering team and billed the same event twice by mistake. He wants Claude to cancel the duplicate and wonders what has to be in place first. In the SuperBooks connector, which lets Claude work in a SuperBooks bookkeeping account, voiding an invoice counts as a destructive operation, as do deletes. The SuperBooks listing describes two conditions for these. First, they sit behind a team-level switch called "Destructive AI tools", which is OFF by default. Second, the credential used for the connection must have the relevant scope, meaning the permission granted at connection. The switch applies in addition to the scope, so neither is enough alone. For Claude to void Kwame's duplicate, his team's switch must be on and his credential must carry the scope.